**`exclude_deleted_users` in the Usage and Cost Analytics API**

`exclude_deleted_users`, an option also found on the legacy Claude Enterprise per-user reports, removes deleted users from results. In the beta Usage and Cost Analytics API it requires `group_by[]=actor`, which groups rows by the identity behind each request. A request that lacks this grouping returns a 400 error. The option drops only rows whose `actor` is a user with `deleted: true`. Rows for other identities stay, and so do rows with `actor: null`.